**Lotte Homeshopping's AI assistant: is that a chatbot for shoppers?**

No, the assistant Anthropic describes serves partner suppliers. According to Anthropic's article "How leading retailers are turning AI pilots into enterprise-wide transformation", Lotte Homeshopping deployed an AI assistant to give those suppliers 24/7 support. It does three kinds of work: it handles QA (quality assurance) inquiries, it validates documentation, and it guides partners through regulatory requirements. Anthropic presents Lotte Homeshopping, alongside Shopify and L'Oréal, as an example of the organizations pulling ahead with AI in retail.